**Re-evaluation in the Claude Cookbook content policy enforcement pipeline**

Re-evaluation in the Claude Cookbook content policy enforcement pipeline means running the rule engine again on fields that were already extracted, for a new ruleset version or a what-if. It is free, since the engine never calls a model. One exception applies: if a new rule adds a derived field (a model-judged field) that the earlier extraction lacks, the content must be re-extracted first. The guide's Python helpers show that case:

```python
fields_v2 = extract_fields(submission, schema, active_v2["derived_fields"], image_path=img_path)
evaluate(
    active_v2["rules"],
    fields_v2,
    {"country": "US", "state": "NJ", "channel": "display", "advertiser_tier": "managed"},
).explain()
```